**Does the claim-chart skill treat breach of contract the same way in Delaware as everywhere else?**

No. In civil mode, the claim-chart skill in the litigation-legal plugin of Anthropic's claude-for-legal GitHub repository starts from a four-element baseline: contract, performance, breach and damages, citing the California pattern instruction CACI 303. For Delaware it lists three elements instead: contractual obligation, breach and damages, with causation folded into breach. Its authority for that is *VLIW Tech., LLC v. Hewlett-Packard Co.*, 840 A.2d 606 (Del. 2003). One more wrinkle applies when the claim seeks specific performance. The skill says Delaware then adds what it labels a "5th element", namely that there is no adequate remedy at law.